Every new session for a concert ticketing company's coordinator agent fails with a 400 error. The Java developer has read the coordinator's tool list twice and finds no forbidden name in it.

The cause can sit on a different agent. Claude Managed Agents (beta, header `managed-agents-2026-04-01`) refuses a new session when a custom tool, meaning a user-defined operation, has a name starting with `ant__`. The check covers the session's own agent after any overrides, and also each agent in the `predefined_agents` list of `subagents` and each agent in the `predefined_agents` list of `workflows`.

Java and PHP spell the list `predefinedAgents`. C# and Go use `PredefinedAgents`, `Subagents` and `Workflows`. The developer goes through both lists, finds `ant__seat_map` on a seating agent, and renames it by updating that agent's `tools`. Existing sessions aren't affected.